**Will the Anthropic SDK catch a typo in `ANTHROPIC_IDENTITY_TOKEN_FILE` at startup?**

No. The SDK opens that file lazily, at the moment it performs the Workload Identity Federation token exchange. The variable holds the filesystem path to the JWT issued by your identity provider, and when that path does not exist, the problem appears as a file-not-found error on the first request rather than earlier.

If you see that error, confirm two things. The projected-token volume, where your platform writes the JWT, has to be mounted. The path in the variable also has to match where the token lands, for example `/var/run/secrets/anthropic.com/token`.